Tomás already pushes Wi-Fi and browser settings to company computers with a device-management tool, and he wants Claude's settings to travel the same way. His complication is that the engineering and finance machines need different values.

Claude Desktop on third-party (3P) supports this through the MDM profile delivery model. The full configuration is deployed to devices, exported as a `.mobileconfig` or `.reg` profile, or as the Linux configuration file (Linux support is in beta). The settings live inside the profile itself.

Every device that a profile targets receives identical settings. To give engineering and finance different values, Tomás makes separate profiles, one per device group, and targets each at its own machines. A later change means exporting and pushing an updated profile. He deploys the configuration before the app so that users land directly in the third-party deployment.